**Should each agent get its own identity in our secret manager?**

*I've run multi-tenant systems for years, and per-workload roles are my habit.*

Here the identity belongs to the server. A self-hosted Claude Managed Agents server uses one identity for its secret manager, and you confine it to the server's prefix, the reserved name range where vault credential secrets are written. The release archive's `iam/` directory has one file for each manager:

- `aws-secrets-manager-policy.json`
- `gcp-secret-manager-role.yaml`
- `azure-key-vault-role.json`
- `hashicorp-vault-policy.hcl`

That single identity reads the whole prefix. To keep two groups out of each other's credentials, give each group its own deployment, with its own identity and its own prefix or key vault. Azure roles cover a whole key vault, so an Azure deployment needs a dedicated key vault.